One item in a gift shop jumped in sales during March, and the owner wants to put most of May's posts behind it. The content-strategy skill in Anthropic's Small Business plugin warns against that leap. A peak in a given month doesn't show that the month's marketing caused it; the cause might be seasonal demand. Pushing hard on a slow-moving product because it sold well once wastes creative energy on something that doesn't resonate. The skill has Claude check whether the peak was seasonal, offering tax-season gifting as one possible explanation, or a one-off spike. If it was seasonal, the product should be positioned for March of next year. If it was a one-off, the owner shouldn't over-index on it. The skill's bad example is reasoning like "Push widgets hard in May because March worked."